# Questions and answers: why `pivot.claude.ai` appears in Claude Office add-in sign-in URLs

**We deploy Claude for M365 through our own cloud provider. Why does the browser land on `pivot.claude.ai`?**

The redirect needs a registered HTTPS URL, and the callback page there fills that role. It displays the authorization code so that the user can paste it into the add-in, carrying it from the browser tab into Office.

**Couldn't the add-in listen on localhost instead?**

No. An Office add-in lives in a sandboxed browser frame that Microsoft 365 hosts. It has no local web server to accept a loopback redirect, and the sign-in tab is cut off from the frame's storage.

**Which redirect URIs belong to Anthropic's Microsoft Entra application?**

The add-in uses three with the Claude for Office application, each for a particular Microsoft sign-in path:

- `https://pivot.claude.ai/auth/callback` is on the Web platform. It's the admin consent confirmation page, and Google sign-in for Vertex AI reuses it.
- `https://pivot.claude.ai/msal-redirect.html` is a single-page application URI. It bridges responses for the Microsoft Authentication Library (MSAL) in Office on the web, where the host can't broker tokens natively.
- `brk-multihub://pivot.claude.ai` is also a single-page application URI. It's the broker for Nested App Authentication on Office desktop and Mac.

None of them receives a Microsoft access token in the URL.

**What do the callback URLs carry?**

Capture traffic on a test machine and inspect the query strings:

| Redirect target | Parameters |
| - | - |
| `pivot.claude.ai/auth/callback` | `code` and `state`, or `admin_consent` and `tenant` |
| `pivot.claude.ai/auth/gateway-callback` (MCP connector) | `code` and `state` |

An `access_token` parameter is absent in every case.